`amount` in a row from `/v1/organizations/analytics/cost`, the cost endpoint of Claude Platform's Usage and Cost Analytics API (beta), is the cost after discounts and before credits. Its companion `list_amount` is the list price. Both are decimal strings in cents, so these illustrative values stand for $42.00 and $50.00:

```json
{"amount": "4200", "list_amount": "5000"}
```

Parse the strings and divide by 100 to display dollars.